**Design note: a production gate that fails closed**

*Goal.* Claude Code, running non-interactively in CI/CD, may act up to the production gate and cannot pass it. Branch protection, per-environment permission tiers and a production deploy hook enforce this together.

*Mechanism.* Deployment is exposed as MCP tools (`release`, `status`, `rollback`), with one server per environment. A single PreToolUse hook on the release tools makes the decision for each environment:

| Environment | Allowlisted tools | Outcome for `release` | Approver |
|---|---|---|---|
| Dev | release, status, rollback | Hook allows it | Nobody |
| Staging | release, status, rollback | Hook asks, or allows it from the pipeline on main | Engineer, or the approved merge |
| Production | status, rollback | Denied unless the hook allows it | Release manager, through the change ticket |

*Why `release` is absent in production.* The job runs with `--permission-mode dontAsk`, which denies calls that would prompt yet still runs a call that a PreToolUse hook approves. With `release` off the allowlist, the hook's allow is the sole way through. Should the hook fail to run, the release is denied.

*Why `rollback` is present.* It is a runbook approved in advance. It should also be the most rehearsed path in the pipeline: one command that the agent can run, exercised regularly in staging. The AI-native SDLC playbook's closing the loop play (Stage 6: Maintain) invokes it when a control band is breached, so it must already be proven.

*Audit.* The hook holds the release until a named release manager authorizes it. Each run uses the agent's own identity, which lets the pipeline log separate the agent's actions from the triggering engineer's.